Sensitive information is retained for limited periods, access to user session data is restricted, and clear policies stand against training models on feedback. These measures are among the privacy safeguards that Anthropic applies to data from the Claude Agent SDK. A developer who wants the complete account can read the Commercial Terms of Service (https://www.anthropic.com/legal/commercial-terms) and the Privacy Policy (https://www.anthropic.com/legal/privacy).